# How to fill in the Microsoft 365 card in Claude for Government

These steps connect Claude Desktop to your agency's Microsoft 365 content through the Microsoft 365 connector. They assume that an application is already registered in Microsoft Entra and that you have the two IDs from its Overview page.

1. **Open the form.** On the Config page, select the **Integrations** category and expand the **Microsoft 365** card.
2. **Enter the IDs.** Put the **Directory (tenant) ID** in **Tenant ID** and the **Application (client) ID** in **Client ID**.
3. **Set Azure cloud.** Use **Commercial** unless your Microsoft tenant is in the GCC High or DoD cloud, in which case pick **US Government GCC-High** or **US Government DoD**. A Microsoft 365 GCC tenant uses **Commercial**.
4. **Review Access.** This picker determines the Microsoft Graph delegated permissions that Claude Desktop asks for when a member signs in. A delegated permission lets the application act for the member, within what that member can already do. The picker can't be left empty: at least one permission must be selected. Each one you select must also be added and approved on the Entra app registration.
5. **Decide on Optional tools.** There are two choices, **SharePoint lists and page publishing** and **Sharing links**. Neither is on by default, and both require Claude Desktop 19.9903.0 or later. Selecting one isn't sufficient for the tools that make changes, because those also need a write permission under **Access**.
6. **Save the card.**

Members receive the connector at one of two moments after you save: the next time their Claude Desktop starts, or the next time they sign in to Claude for Government. To check your work, restart Claude Desktop on your own device.